Hoping to cover only the requests from its code-review bot, a software vendor's developer sketches a per-request flag. The bot and a meeting-notes tool both send traffic through the Default Workspace on Claude Platform on AWS, and he wants the notes tool left as it is.

Enterprise Frontier Safeguards (EFS, in beta) is scoped by workspace. Once it is on for a workspace, it applies to every request to every model there, so two tools that share a workspace get the same treatment, whichever model each one calls. Splitting traffic means splitting workspaces: the code-review bot moves to a separate workspace where EFS is turned on, and the notes tool stays in one without it. The bot has to move regardless, since the Default Workspace can't use EFS at all.